# Troubleshooting: an MCP client shows the same prompt repeatedly during a task

**Applies to:** clients implementing the MCP Tasks Extension per SEP-2663 (created 2026-04-27, status Final; consult the current MCP specification for later changes).

**Symptom.** A tool call runs as a task, and the user sees "Please enter your name." again each time the client polls.

**Cause.** A server that needs user input mid-task marks the task `"input_required"` and delivers the request in `inputRequests` on the next `tasks/get` response. That field is effectively a point-in-time snapshot of every server-to-client request still outstanding for the task. Until the user answers, the request remains outstanding, so another poll returns it again. The server is behaving as designed.

**What to inspect.** `inputRequests` is an object, and each key maps to a request with a `method` and `params`. In this elicitation the key is `name`:

```json
"inputRequests": {
  "name": {
    "method": "elicitation/create",
    "params": {
      "mode": "form",
      "message": "Please enter your name.",
      "requestedSchema": {
        "type": "object",
        "properties": { "name": { "type": "string" } },
        "required": ["name"]
      }
    }
  }
}
```

**Fix.** Deduplicate by key, which SEP-2663 advises for the sake of the user experience. If `name` is already on screen, skip it when it reappears. After the user replies, send `tasks/update` and put the answer in `inputResponses` under the key that the request used:

```json
{
  "jsonrpc": "2.0",
  "id": 6,
  "method": "tasks/update",
  "params": {
    "taskId": "786512e2-9e0d-44bd-8f29-789f320fe840",
    "inputResponses": {
      "name": {
        "action": "accept",
        "content": { "input": "Luca" }
      }
    }
  }
}
```